Sam writes tests for an admin tool that manages his company's Anthropic organization. His mock server answers PUT and PATCH for edits, by habit, and none of the edit tests reach those handlers.

The beta `update` methods under `client.beta.organization` in the Anthropic TypeScript SDK send POST, not PUT or PATCH. That holds for all eight of these resources, whose paths follow /v1/organizations/:

| Resource | POST path |
|---|---|
| Users | users/{user_id} |
| Workspaces | workspaces/{workspace_id} |
| Workspace rate limits | workspaces/{workspace_id}/rate_limits/{rate_limit_id} |
| Workspace members | workspaces/{workspace_id}/members/{user_id} |
| Workspace service accounts | workspaces/{workspace_id}/service_accounts/{service_account_id} |
| Compliance settings | compliance_settings |
| IP allowlist | ip_allowlist |
| Google project data controls | providers/google/projects/{project_number}/data_controls |

Sam re-registers his handlers as POST. A call such as `client.beta.organization.users.update(userID, { ...params })`, where `params` holds the request parameters, then matches POST /v1/organizations/users/{user_id}.